**`EnvironmentWorker` version requirement for async tools**

`EnvironmentWorker` serves tool calls for Claude Managed Agents (beta) sessions, as does the session tool runner. Update whichever one you use to the latest version before you use async tools, the session setting that lets the agent keep working while its calls run. The option on both that covers how many calls run at the same time is `max_concurrent_calls`. TypeScript spells it `maxConcurrentCalls`, and Go spells it `MaxConcurrentCalls`.